**Install something, or just restart?**

Two translators at a localization agency can't reach the server that holds their project files from Claude Desktop. Both error cards mention OpenSSH, and the support technician has to decide whether both computers need new software.

In each SSH remote session, Claude Desktop used its built-in SSH client, while the host needs the device's OpenSSH client. The reasons differ.

The first card reads "Ask your IT team to install Microsoft OpenSSH 9.4 or newer, then quit and reopen Claude". The app found no usable OpenSSH client, so the technician installs that version or a newer one, and the user restarts the app.

The second reads "Quit and reopen Claude; if this comes back, ask your IT team to let Claude use the system OpenSSH client". The device couldn't start the OpenSSH client earlier in this run of the app, so a restart comes first.